**Classify honestly, and do it early**

What an organization really does determines how it is labeled, whichever label might seem more convenient. A Claude Platform company should compare each of its organizations with the setup guide's definitions and settle the result before setup begins. The timing matters because one of the two possible selections, **Customer use**, can't be undone by the company on its own. This classification is the internal use or customer use question that the Verification Portal asks in setup for the beta Enterprise Frontier Safeguards (EFS) program.